Suppose a forecast tool should return 12 hours of data unless Claude asks for a different number. In the Claude Agent SDK, the work is split between two places in the custom tool's definition. The schema tells Claude that the argument can be skipped, and the fallback value of 12 goes in the handler code, which fills it in when nothing arrives. This pairing, declared optional in the input schema and defaulted in the handler, is how you make a parameter optional in both the Python and TypeScript SDKs.